# The Three Weekly Operational Metrics in Anthropic's On-Call Kit

Anthropic's On-Call Kit (the GitHub repository `anthropics/oncall-kit`, a reference implementation that is not maintained) puts Claude in a team's incident channel. When an alert fires, Claude posts a first-pass diagnosis and a human decides what to do. The file `eval/replay.md` describes replay evaluation, in which Claude's triage is re-run on resolved incidents and graded. The same file defines three standing measures that outrank the replay score. They are tracked weekly, and they judge the on-call system as a whole instead of any one diagnosis.

**On-call health** follows incidents and pages week over week. The numbers are split between business hours and off-hours, and false pages are counted as well.

**The rubber-stamp fraction** looks at the week's diagnoses and asks how many a human acted on without any recorded verification step. A diagnosis falls into this group when no evidence link was clicked, nobody pushed back, and no independent check was noted in the thread. The fraction is trended in the weekly handoff beside false pages.

**The "bad change escaped" counter** is whatever the team has that corresponds to "PRs reverted because a bad merge got through". It belongs on a dashboard that humans already look at. `eval/replay.md` names this counter the north-star number, on the grounds that it shows whether faster triage is actually protecting the system.

Each metric points at a different part of the operation. On-call health describes the load of incidents and pages, the rubber-stamp fraction describes how people treat Claude's diagnoses, and the escape counter describes whether bad changes still get through.